**Q: What's the layout of the audit file that the anthropics/healthcare Prior Authorization Review skill writes?**

A: The audit justification document, saved at `outputs/audit_justification.md`, begins with a required disclaimer header marking it as an AI-assisted draft. Eight sections follow in this order:

1. Executive Summary
2. Medical Necessity Assessment
3. Criterion-by-Criterion Evaluation
4. Validation Checks
5. Decision Rationale
6. Documentation Gaps
7. Audit Trail
8. Regulatory Compliance

Documentation Gaps is conditional: it applies if there are any gaps, and each gap is listed with its criticality level and its impact on the assessment. Claude produces the document in Step 5b of the skill's Intake & Assessment subskill.